**Trimming code that fights the cache**

A genealogy research agent pulls census pages and ship manifests into its conversation, one after another. To keep things manageable, the developer wrote a function that chops older material whenever the history feels long. Its cutoff is a guess, and it sometimes fires to remove just a few lines.

Context Editing in the Claude API does this job through configuration. It clears content based on configurable thresholds, which replace her guessed cutoff. It also has a minimum-to-clear setting, which speaks to the case of edits that remove very little.

Context Editing affects the prompt cache, so she does not pick these values in isolation. She checks what gets cleared, sets the thresholds and the minimum-to-clear value with the cache effect in mind, and then removes her trimming function.